The initiating-coverage skill, in the equity-research plugin of Anthropic's anthropics/financial-services repository, calls for a 300-400 word bio of each key executive during company research. A bio includes the executive's current role and responsibilities, prior roles and companies (the last 2-3 positions), key accomplishments and track record, education and credentials, years of experience in the industry and time at the current company.